The example correlation table in the On-Call Kit's `test-failures.md`, fictional content published by Anthropic, begins with two rows that tie a symptom to a recent change. When the executed-test count has dropped and a skip/filter config or flag changed in the window, the filter is usually over-matching, so the step is to propose reverting it and verify that the count recovers. When all pipelines fail simultaneously and a runner-image or shared-dependency update landed in the window, the usual meaning is an environment regression, and the step is to propose pinning the previous image.